**Q: I'm filling in the event subscription form in Zoom Marketplace for my Rivet app. What should the endpoint URL point at?**

The Zoom plugin's rivet-sdk skill gives two rules for wiring Marketplace subscriptions to a Rivet app. First, the endpoint URL must target each module's receiver port, the port on which that module's webhook receiver runs. Second, the endpoint path should include `/zoom/events`, which matches how webhooks reach a Rivet app, as `POST /zoom/events`. In an app with several modules, each on its own unique port, that means checking the URL module by module, so that every subscription targets the receiver port of the module it is meant for.